**`skills` in the Archive Agent example response**

`skills` is an array in the example Managed Agents agent object returned by Archive Agent, a beta endpoint of the Claude API. Every entry has three fields: `skill_id`, `type` and `version`. The example contains one Anthropic skill and one custom skill:

```json
"skills": [
  { "skill_id": "xlsx", "type": "anthropic", "version": "1" },
  { "skill_id": "skill_011CZkZFNu9hAbo3jZPRgTmx", "type": "custom", "version": "2" }
]
```

The `version` values are strings.